**Not found, rate limited, everything else**

Four Anthropic SDKs handle Claude API errors in the same three steps: 404 first, 429 next, and a general base class last. Go and Rust stand apart and do not follow this pattern. In PHP the sequence looks like this:

```
catch (NotFoundException) ... catch (RateLimitException) ... catch (APIStatusException)
```

The final step is `AnthropicApiException` in C# and `AnthropicServiceException` in Java. Ruby's last `rescue` names `Anthropic::Errors::APIStatusError`.